An operations engineer named Tomás archived an old credential in a Claude API vault last week. Now he is reconstructing which logins the vault has held over time, but when he lists its contents the retired entry is missing, and he suspects that it was lost.

The missing entry matches the default behavior of the beta List Credentials endpoint, `GET /v1/vaults/{vault_id}/credentials`, which omits archived credentials unless asked for them. The optional boolean query parameter `include_archived` controls this and defaults to `false`. Setting it to `true` brings archived credentials into the results:

```bash
curl "https://api.anthropic.com/v1/vaults/$VAULT_ID/credentials?include_archived=true" \
    -H 'anthropic-version: 2026-10-21' \
    -H 'anthropic-beta: managed-agents-2026-04-01' \
    -H "Authorization: Bearer $ANTHROPIC_API_KEY"
```

For his everyday scripts, which should see only credentials that are not archived, Tomás can leave the parameter out.